`@JsonIgnore` excludes a `public` field or a `public` getter method from the JSON schema that the Anthropic Java SDK generates for a tool's parameters. It goes on the member itself, inside a tool class, meaning a class passed to `addTool(Class<T>)` on the beta `MessageCreateParams` builder.

```java
static class GetWeather {

    public String location;

    @JsonIgnore
    public int callCount;
}
```

In this class `location` is a tool parameter, and `callCount` stays out of the schema.